**Productised: product and page tools**

Productised, a plugin in the Claude marketplace, lists a set of tools for building and managing products and pages. Four have "product" in their names: `create_product`, `generate_product`, `clone_product` and `delete_product`. Two are named for pages, `create_page` and `delete_page`, and two for nodes, `add_node` and `delete_node`. The set also includes `generate_plan`, `apply_theme` and `get_design_system`.